A senior associate is planning the week before an investment committee meeting and needs to know what files and findings will come back if Claude analyzes a target's customer economics. The unit-economics skill in the private-equity plugin of Anthropic's anthropics/financial-services repository ends its workflow with three deliverables.

The first is an Excel workbook. It contains the ARR bridge, which walks from beginning to ending annual recurring revenue; the cohort matrix, which tracks each annual customer cohort over time; and a unit economics dashboard. The second is a summary slide with key metrics and benchmarks. The third is a list of red flags and areas for further diligence, which the associate can use to plan follow-up questions. The repository describes such work as drafts for review by a qualified professional, and it makes the user responsible for verifying outputs.